**The Remote Control footer pill in Claude Code for VS Code**

The Remote Control footer pill replaced the Remote Control banner in VS Code with Claude Code 2.1.251 (August 28, 2026). It appeared in two states, while Remote Control was on and when Remote Control had failed. The pill opened the session on claude.ai/code. Turning the feature on or off was done with a slash command:

```
/remote-control
```